**Q: I have Claude in Excel set up. Am I right that the tabular-review skill in Anthropic's corporate-legal plugin should build the workbook right there rather than through a script?**

Yes. The skill's Excel Output Spec, in the anthropics/claude-for-legal repository, tells Claude to build the workbook directly in Excel via the Office agent whenever Claude in Excel / the Office agent is available. It calls this the preferred path and gives three reasons: formatting is preserved, the reviewer gets to work in their native tool, and the cell-comment pattern is supported natively. That pattern puts the supporting quote and its location in a comment on each data cell, so they appear on hover.